**Which vendors does Anthropic name as partners for Claude OpenTelemetry traces? Full list, please.**

There are 19 partner platforms for the OpenTelemetry traces that the Claude API and the Anthropic SDK generate. In alphabetical order, they are:

1. Amazon CloudWatch Omni
2. Arize AI
3. Braintrust
4. Databricks
5. Datadog
6. Dynatrace
7. Elastic
8. Grafana Cloud
9. Honeycomb
10. Langfuse
11. LangSmith
12. Mixpanel
13. New Relic
14. PostHog
15. Pydantic Logfire
16. Raindrop
17. Sentry
18. Snowflake
19. Splunk

A trace is the complete record of one request through your system. Each of these partners can receive such traces, and so can any other platform that accepts the OpenTelemetry Protocol (OTLP).